**When a competing request blocks a Workspace setting change in the Claude API**

Two requests can touch the same Workspace through the Claude API's beta organization endpoints. If another request has changed the Workspace, the current one may leave a setting untouched and answer with status 409. The `field` value identifies which setting stayed as it was, and the accompanying `details` object has the type `BetaWorkspaceChangedConcurrentlyErrorDetails`. The code that marks this conflict is `workspace_changed_concurrently`:

```
error_code: "workspace_changed_concurrently"
```